**`*.svc.ms` and the local Microsoft 365 connector**

`*.svc.ms` is the host pattern that the local Microsoft 365 connector in Claude Desktop on 3P needs for PDF versions of Office documents such as Word and PowerPoint files. The connector follows a Microsoft Graph redirect to a host that Microsoft chooses, and on a commercial tenant that host is under `*.svc.ms`. Allow it on every cloud, since Microsoft lists it with the SharePoint and OneDrive endpoints for commercial and GCC, GCC High, and DoD tenants.